Notifications, reminders, alerts and one-time passcodes (OTP) are kinds of customer text messages that Claude can send over SMS, WhatsApp or RCS through a connector in the Claude marketplace on claude.com. Its listing says it is meant for sending and managing customer messages and for building and managing production messaging agents and workflows. That connector is called Sent, and it links Claude to the Sent messaging service.